After an incoming demand letter has been triaged, in-house counsel need it routed somewhere: into a new matter, into a counter-response sent as an outbound demand, onto a matter that already exists, or nowhere further as a standalone item. Which of these four routes applies depends on the triage recommendation together with the user's confirmation. Anthropic's litigation-legal plugin, part of the claude-for-legal repository on GitHub, gives Claude this routing job in the `demand-received` skill's Step 7, titled "Hand off."